**I'd rather not scatter string literals around my Go code. Now that `BetaManagedAgentsAgentMessageEventTypeAgentMessage` is removed, is there still a typed way to get that value?**

Yes. Anthropic's Go SDK v2 (Claude API version `2026-10-21`) gives required one-value fields a type from the `shared/constant` package. For the beta Managed Agents agent message event that type is `constant.AgentMessage`, and `constant.ValueOf[constant.AgentMessage]()` returns its value. Any variable, struct field or parameter you had declared with the removed enum type should be redeclared with the field's new type.

For checking a response, the standard replacement for the old constant is simply the string:

```go
switch event.Type {
case "agent.message":
}
```